A cinema chain's weekly report grows slower and consumes more tokens with every venue added. Claude looks up one venue, reads all its ticket rows, then moves to the next, so the model is consulted once per venue.

Batch processing with programmatic tool calling on the Claude API addresses both symptoms. Claude writes one loop that calls your tool for every item inside a code execution container. This requires the code execution tool, version `code_execution_20260120` or later, and `"allowed_callers": ["code_execution_20260120"]` on the lookup tool.

Model round trips fall from N, one per item, to 1. Large result sets get processed in code before anything returns to Claude. Tokens are saved because Claude receives an aggregated conclusion, such as the best-selling venue, in place of raw rows. Your application still supplies a `tool_result` for each call whenever the code pauses.